Suppose a thread in a Claude project needs a plugin, skill, MCP server, or tool that you installed only on your laptop. If the thread runs in the cloud, it won't find that local installation. The kind of thread that uses your machine's setup is one Claude runs on your machine through Remote Control. Projects, where Claude starts a thread per task from one ongoing conversation, are a public beta on the Pro, Max, Ultra, Team, and Enterprise plans.